Oleksandr, a cloud engineer, has a Zoom app in which users authorize access themselves, and he plans to change the component that receives its incoming requests. He assumes the authorization flow will carry over untouched. The Rivet SDK skill in the partner-built Zoom plugin for Claude says otherwise: in Zoom Rivet, User OAuth behavior depends on the choice of receiver, and the limitations of `AwsLambdaReceiver` must be handled explicitly.

The two settings meet in one place. The skill confirmed that Rivet module clients are instantiated with auth and receiver options, and that OAuth helper behavior is embedded in the client lifecycle. Before adopting `AwsLambdaReceiver`, Oleksandr should identify its limitations for User OAuth and write handling for them. The skill's recommended compatibility table helps him track the pairing, since it includes both `auth_flows` and `receiver_type`.